**Limiting hosts and folders in Claude Desktop on 3P**

An administrator who defines the allowed egress hosts for Claude Desktop on 3P (third-party) sets `allowedEgressHosts`, a key called `coworkEgressAllowedHosts` in versions before 19.28495.0. The allowed workspace folders are defined in `allowedWorkspaceFolders`. Blocking reads outside working directories is done with `blockReadsOutsideWorkingDirectories`, and skipping the WebFetch domain check is done with `skipWebFetchPreflight`. These four Capabilities settings can also be used in an Admin Console deployment.